**Q: Which skills in the Zoom plugin do I lean on to pull recordings into my own bucket, and how do the pieces connect?**

Two skills cover the Recording Download Pipeline in the partner-built Zoom plugin (anthropics/knowledge-work-plugins). The `webhooks` skill handles receiving recording events from Zoom, and the `zoom-rest-api` skill handles downloading the recordings themselves. The architecture is a chain of three stages. It starts at the Zoom cloud recording, passes to a webhook handler, which is the endpoint on your side that receives Zoom's event, and ends at your own storage, for example an S3 or GCS bucket.